`claude-mythos-5-2` and `claude-fable-5-2` are the two values allowed for the advisor's `model` when the advisor tool runs with Claude Fable 5.2 as the executor. The executor is the model that uses the tool, and the advisor is the model it consults. If an existing setup names any other advisor, that setting must change as part of migrating from Claude Fable 5.1. Claude Mythos 5.2 has the same capabilities as Claude Fable 5.2 but is available only to organizations verified through Anthropic's verification programs, such as the Cyber Verification Program.